**Our tunnel page has no Connect tokens section. Is something broken?**

*I'm following the Claude Enterprise troubleshooting steps for MCP tunnels, but our tunnel's page in claude.ai doesn't look like I expected. There's no Connect tokens section at all.*

That absence is one of the marks of a research preview tunnel. The others are a **Beta** badge or a **Beta token** on the tunnel's page in claude.ai. For such a tunnel, the release you run decides what to do. On release 3.0.0 or later, the Claude Enterprise MCP tunnel troubleshooting instructions apply. On an earlier release they don't, so follow the procedure for upgrading from research preview, or contact your Anthropic account team.